**Is Claude's data residency feature available on every model, and does using it rule out zero data retention?**

No on both counts. Data residency on Claude Platform, which includes the `inference_geo` control over where model inference runs, works only on select models. Claude 4.6 and later models support it, while older models return a 400 error if a request includes the parameter. Check the model list for your platform, since the Claude API, Claude Platform on AWS and Claude Models on Google Cloud (Anthropic managed) differ slightly.

On data handling, the feature is eligible for zero data retention, with restrictions that apply to Covered Models. It is also eligible for HIPAA readiness. That eligibility covers `/v1/messages` calls made with `inference_geo`.